Reusing the existing project looks like the shortest route for a video-captioning service. That Google Cloud project already handles live Claude requests for several broadcasters all day, and the team figures it can add its own bucket for retained prompts and responses there.

For Enterprise Frontier Safeguards (EFS) on Claude models on Google Cloud (Google managed), this is the wrong project. EFS is the beta (Preview) feature that stores retained data in a platform's own Cloud Storage bucket, and a project's requests can be refused while EFS is being set up. In the busy project, the refused requests could be the broadcasters' live ones.

The team should use a project with no production traffic, where it holds the Owner role, and dedicate it to end customers who have EFS. That project is the one to link in Anthropic's Verification Portal.